**Does Anthropic do anything to spot weaknesses or keep malware out of the systems that hold my Claude data?**

Yes. Among the system security measures that protect data for users of Anthropic's consumer products, three address this directly. Anthropic carries out regular security monitoring and vulnerability checks. It keeps its anti-malware protection up to date. It also uses network segmentation, which means dividing a network into separate parts. These measures are described for the consumer products, such as Claude Free, Claude Pro and Claude Max, and for Claude Code when accounts on those plans use it. They are part of a longer set of industry-standard measures, and Anthropic does not present its published list as complete.